Replies from a municipal library's email-drafting tool are uneven. It handles overdue-book questions well, since the prompt to Claude contains two samples of those, but stumbles on room bookings and interlibrary loans. The developer kept the samples few because each one is resent with every message.

Claude prompt caching changes that trade-off. It suits detailed instruction sets: extensive lists of instructions, procedures and examples that fine-tune the responses. Developers often include just an example or two, but with caching you can get better performance from 20+ diverse examples of high-quality answers.

The developer can collect the librarians' best replies across many topics, place them with the procedures at the beginning of the Messages API prompt, and put `"cache_control": {"type": "ephemeral"}` on the last block of that stable material. Each patron's email comes after the breakpoint, and the examples must stay identical between calls.